# Worked example: finding artifacts in a Claude data export

Priya exports her Claude data and looks for four artifacts she remembers making.

The first, a trip planner she created recently, appears in the export's artifact list as a link. Entries in this list can also show a title, description, type, dates, view counts, and how many people the artifact is shared with. The planner's text, files, comments, and earlier versions aren't in the export, and neither are the files she uploaded to it. Its saved data may or may not be there, because Anthropic is removing that data from exports and it can still appear until the change reaches her.

She deleted the second artifact, so the list omits it. The third came from a chat in August 2026. Artifacts made in a chat before September 16, 2026 are called legacy artifacts, and the list omits those too. Priya looks in the original chat, which is where a legacy artifact's text usually is.

The fourth she had asked to add to Explore. The export includes a list of artifacts she added or asked to add to her profile or Explore, along with her Claude profile and her hearts. Each heart records when she gave it, and links to the artifact if it is still public.

To keep the trip planner, Priya signs in with her active Claude account, which has access to it, and follows the link. It opens because the artifact is still available. She then exports or downloads it, if that option is available, knowing the copy may lack its saved data.